**Audio and chat compared in the Zoom Windows Meeting SDK**

The architecture guide in the partner-built Zoom plugin (anthropics/knowledge-work-plugins repository) works through audio mute/unmute in three steps and then repeats them for chat. The steps are to read the header file, implement the event listener, and use the feature by getting the controller, calling `SetEvent` and calling controller methods. A listener receives callbacks, and a controller carries the actions.

| | Audio | Chat |
|---|---|---|
| Header | `SDK/x64/h/meeting_service_components/meeting_audio_interface.h` | `meeting_chat_interface.h` |
| Listener interface | `IMeetingAudioCtrlEvent` | `IMeetingChatCtrlEvent` |
| Controller interface | `IMeetingAudioController` | `IMeetingChatController` |

For chat, the guide lists the callback `onChatMsgNotification(IChatMsgInfo* chatMsg)` on the listener interface. The chat controller offers `SetEvent(IMeetingChatCtrlEvent* pEvent)` for registration and `SendChatTo(const wchar_t* receiver, const wchar_t* content)` for sending. Both arguments of `SendChatTo` are wide-character strings.

The example listener reads the sender's display name and the message text from the `IChatMsgInfo` object and prints them through `std::wcout`:

```cpp
class ChatEventListener : public IMeetingChatCtrlEvent {
    void onChatMsgNotification(IChatMsgInfo* chatMsg) override {
        std::wcout << L"[CHAT] From: " << chatMsg->GetSenderDisplayName()
                   << L", Message: " << chatMsg->GetContent() << std::endl;
    }
};
```

Using chat follows the same third step as audio. The code obtains the controller from the meeting service, registers a new listener, and sends a message addressed to `L"everyone"`:

```cpp
IMeetingChatController* chatCtrl = meetingService->GetMeetingChatController();
chatCtrl->SetEvent(new ChatEventListener());
chatCtrl->SendChatTo(L"everyone", L"Hello from bot!");
```